Cowork's workspace got different recovery behavior in Claude Desktop v18.19841.1 (2026-12-01). When the workspace stopped unexpectedly, Claude's next command no longer started it again. Commands failed until the workspace was running. To start the workspace after such a stop, the user sends a message in a new task.